**Pairing Session: Why the Agent Forgot**

Two engineers were debugging an assistant built on Claude Managed Agents.

**Ines:** Yesterday a user told the agent that she wants short summaries. Today it has no idea.

**Tomas:** That is the default. A new session can't see what the agent learned in earlier ones. For things like per-user preferences or project context you want a memory store, which is in public beta. It is a collection of small text documents that lasts across sessions.

**Ines:** How do I make one in Python?

**Tomas:** Like this:

```python
store = client.beta.memory_stores.create(
    name="User Preferences",
    description="Per-user preferences and project context.",
)
print(store.id)  # memstore_01Hx...
```

**Ines:** I was going to put our ticket number in `description`.

**Tomas:** The agent is the one who reads that field. It is passed along so the agent knows what the store holds, so write it for the model.

**Ines:** Do I have to build a tool for saving and loading?

**Tomas:** No. Once the store is attached through the session's `resources[]`, it shows up in the container as a mounted directory. The agent uses its ordinary file tools on it, and a note in the system prompt tells it that the mount is there.

**Ines:** Then I could save the user's calendar token there as well.

**Tomas:** Never do that. Memories return word for word in future contexts, so a token written once is replayed into every later session that mounts the store. Use a vault `environment_variable` credential for it. If a secret ever does get written, delete that memory and redact the versions that contain it.